Model routing on Claude Platform is the practice of sending different requests to different Claude models. It fits well between kinds of traffic: quick lookups can run on one model and long research sessions on another, with each conversation keeping its assigned model from first turn to last. It fits badly inside a conversation. Switching models partway through starts the prompt cache over, so the prefix that was cached for the earlier turns no longer helps.